Firewall rules that you write yourself take over the role of `limited` networking when an agent's tools run on your own machines, because that environment setting applies to cloud environments. You also lose access to environment variable credentials in this setup, so an agent design that depends on them won't carry over. Both differences come with the self-hosted sandbox in Claude Managed Agents (beta), as opposed to the cloud environment that Anthropic secures.